An infrastructure engineer has a new automated job that cannot run under one of the repository's security rules, and the hardening check keeps failing. A teammate suggests turning the check off for it. The CLAUDE.md file of the anthropics/claude-agent-sdk-python repository rules that out: "Do not skip or weaken the check."

CLAUDE.md gives another route. When a job cannot meet the firewall-runner protection (`runs-on: ubuntu-24.04-firewall`) or the auto-permission-mode protection (`--permission-mode auto` in `claude_args`), it is added, with the reason, to the matching exemption table in `.github/scripts/check_workflow_hardening.py`.

One table carries an extra condition. A job listed in `EXEMPT_FROM_AUTO_MODE` must set no permission mode at all, so the exemption does not let the engineer choose a different mode. If auto mode is the problem, she records the job and its reason there and removes any permission mode setting from the job.